An agent that needs a Python version other than 3.11 in a `cloud` environment of Claude Managed Agents (beta) does not have to install one, provided it is 3.10, 3.12, or 3.13. All four versions are already in the sandbox, along with Poetry, uv, and pip for managing packages. The agent picks a version by calling that version's own command, while plain `python3` stays on 3.11. For 3.12 the command is:

```bash
python3.12
```